The only Owner at a small animation studio is free for one short call this week. The engineer linking claude.ai to the studio's asset server must work out what to have ready beforehand.

In a Claude Enterprise MCP tunnel, the stack's proxy needs a server certificate from a certificate authority (CA) that the tunnel trusts. When you bring your own certificates, a newly created CA gets that trust by being added to the tunnel together with an Owner (Owner or Primary Owner). The timing depends on the option:

- **Your own CA:** create the CA, add it with the Owner right after, then give it to the setup component.
- **Your own server certificate:** create the CA, issue the server certificate, add the CA with the Owner, and only then check the server certificate.

The studio chose the second option, so the engineer issues the certificate before the call and runs the check afterward.